A programmer at a conference organizer has her Windows app joining Zoom meetings. Next she wants to work with the attendee list, the chat and the recording, and she is unsure where those features are reached.

In the Zoom Meeting SDK for Windows, `IMeetingService` hands out a separate controller for each feature. The Zoom plugin's Windows reference, in Anthropic's knowledge-work-plugins repository, lists five getters, each returning a pointer to the matching interface:

- `GetMeetingVideoController()` returns `IMeetingVideoController*`
- `GetMeetingAudioController()` returns `IMeetingAudioController*`
- `GetMeetingRecordingController()` returns `IMeetingRecordingController*`
- `GetMeetingParticipantsController()` returns `IMeetingParticipantsController*`
- `GetMeetingChatController()` returns `IMeetingChatController*`

Her attendee list needs the participants controller, and her chat feature needs the chat controller. The reference's recording example checks the returned pointer for null before using it:

```cpp
IMeetingRecordingController* recordCtrl =
    meetingService->GetMeetingRecordingController();
if (!recordCtrl) {
    std::cerr << "Failed to get recording controller" << std::endl;
    return false;
}
```